An operations manager notices that the shop floor's output figure disagrees with the figure in the business system, and he has a report due. He does not know any command names and simply types, "why don't these numbers match."

In Anthropic's Claude for Manufacturing plugin, that phrase is one of the triggers for the data-consolidate skill, which joins the plant's exports and connector data into one dataset. The skill is meant for use when someone says "pull the data together," "consolidate the exports," "build the dataset," "join production to the ERP," or "why don't these numbers match."

It is also meant to run before any reporting or quoting skill. The plugin's data-dependent skills read the consolidated dataset by default rather than going back to the raw sources, so the manager's report needs that dataset built first.